**Q: I've worked with Salesforce for years. In Anthropic's Small Business plugin I'd expect to call `describe` on `Lead` and get the `Status` picklist back. Is that how it works?**

No, because `describe` describes operations, not objects. The plugin's `crm-of-record.md` explains that Salesforce's standard objects and fields are reached through Headless 360's four tools, `discover`, `describe`, `dispatch_readonly` and `dispatch`, and never as tools of their own.

Getting a picklist such as the lead `Status` values takes three steps:

1. Use `discover` to find an object-describe operation.
2. Use `describe` on that operation.
3. Run the operation with `dispatch_readonly`.

The picklist comes from the operation run in the third step.